How does an organization stop Anthropic from using an Amazon S3 bucket that its workspaces have already left? In the Enterprise Frontier Safeguards (EFS) beta, such a customer-owned bucket shows as **Draining** under **Storage destinations** on the Claude Console's Data retention page. Anthropic's use of the bucket ends when the organization deletes that storage destination. Decide carefully first, because a deleted storage destination can't be brought back. An organization that isn't allowed to delete it should talk to its Anthropic account team before removing Anthropic's access.